The Leadfeeder connector for Claude includes seven tools for lists and tags. Four concern lists: `create_list`, `delete_list`, `add_company_to_lists` and `add_contact_to_lists`. The other three concern tags: `create_tag`, `delete_tag` and `assign_tags_to_company`. Building and tagging lists is one of the jobs that Leadfeeder's marketplace listing says a user can ask Claude to do in plain language once the connector is in place.